Can a principal whose managed policy has the `List*` wildcard see compliance data on Claude Platform on AWS? It gains `ListComplianceActivities`, the IAM action for the Compliance API's Activity Feed audit log. That wildcard does not bring in Safety Cases, the review of messages flagged by automated safety monitoring: `Get*` and `List*` neither grant those actions in an `Allow` nor block them in a `Deny`. Among managed policies, the only one that contains the Safety Cases actions is `AnthropicFullAccess`.